**Syncing two kinds of membership**

*I'm mirroring our team directory into Anthropic. There's the company-wide list of people and the per-workspace lists. Are those one resource with a filter?*

They are two Admin API resources with different names. People in the organization are `users`, and people in a given workspace are `members`:

| Level | REST path | Python accessor | Methods |
| --- | --- | --- | --- |
| Organization | `/v1/organizations/users` | `client.beta.organization.users` | `list`, `update`, `remove` |
| Workspace | `/v1/organizations/workspaces/{id}/members` | `client.beta.organization.workspaces.members` | `add`, `list`, `update`, `remove` |

Of the two, `add` appears on workspace members. Invitations to the organization are their own resource, `client.beta.organization.invites`. When your sync job reads the organization list with `client.beta.organization.users.list(limit=10)`, the Python iterator fetches further pages automatically, and `limit` sets the page size, not the total.